Three months into a platform upgrade, an engineering director wants to see what has already shipped without scrolling past every finished pull request from the early stages.

On a status page built by the project-artifact skill (a Claude Code plugin skill in anthropics/claude-plugins-official), the done rows are fed by recently merged PRs. The skill fetches them with `gh pr list` and these options:

```bash
--state merged --json number,title,url,mergedAt --limit 40
```

PRs on the page are grouped into stages by X.Y numbers, where X is the stage. Once every PR in a stage has merged, the skill collapses that stage into a single summary row reading "N PRs, all merged" instead of listing each one. The director sees one line for each finished stage.